Kiosk software for a laundromat chain reads `response.content[0].input` to learn what Claude wants looked up in the machine guides. It passed a quick test, but the line assumes the lookup request is the first item in the response.

On the Claude Messages API, the `tool_use` block, Claude's request to run a custom tool, is not always first. With the Python SDK, iterate to find it and confirm it isn't `None`. Then take the search text from `tool_use.input["query"]` and tie the reply to the request with `tool_use.id`. Below, `search_knowledge_base` is the app's own function, which returns `search_result` blocks of citable guide text.

```python
from anthropic.types import ToolResultBlockParam

tool_use = next((block for block in response.content if block.type == "tool_use"), None)
if tool_use is not None:
    tool_result = search_knowledge_base(tool_use.input["query"])
    reply = ToolResultBlockParam(
        type="tool_result",
        tool_use_id=tool_use.id,
        content=tool_result,
    )
```

The `query` key comes from the tool's input schema.